**Keeping long Bash commands unsplit on Windows**

On Windows, Claude Code can split a long Bash command into multiple arguments. An organization that wants to stop this splitting has to do it through the managed settings it deploys, as `~/.claude/settings.json`, `.claude/settings.json`, and `.claude/settings.local.json` are not valid homes for the control. The key that stops the split is `disableWindowsBashCommandSplit`.